A craft brewery's developer is sketching how a production-planning agent will reach the malt supplier, the keg tracker and the distributor. Her first diagram draws an arrow from each token straight to the agent's session, and she can't tell which ID the session is supposed to receive.

Claude Managed Agents (beta) arranges secrets in two levels. The outer level is the vault, found under `/v1/vaults`, which is the container that gets attached to sessions via `vault_ids`. The inner level is the credential: one individual secret stored inside a vault. Its path names both levels:

```
/v1/vaults/{vault_id}/credentials/{credential_id}
```

For the brewery, one vault can hold three credentials, one per partner. The session receives the vault's ID. A credential ID is what she uses, together with the vault ID, to read, update, archive or delete a single secret.